The provisioning job at a fleet-maintenance software company runs as separate calls. One call connects a customer's storage bucket to a workspace, and a later call changes the review setting. The job never reaches the later call, because Anthropic rejects the first.

This is how Enterprise Frontier Safeguards (EFS) behaves on Claude Platform when a company offers it to customers: Anthropic refuses to attach a bucket or key to a workspace while Anthropic Human Review is still on. In this job, Human Review is still on at the moment the bucket is attached, so the first call is refused.

The fix is to merge the two steps. With the Admin API, send one request that sets both storage fields, so that the bucket is attached and Human Review is turned off in the same request.